**How many kinds of thinking-related block can a response hold?**

The count is two when a Claude API response uses thinking. This matters to someone writing test cases for response handling: tests built around just one kind leave the other unexercised, even though the API can return it. The first kind is called a thinking block, and the second is called a redacted thinking block.